**How to authenticate, fetch a meeting and connect to Zoom's WebSocket in Node.js**

These steps follow Pattern 2 (REST API + WebSockets) of "Retrieve Meeting Details and Subscribe to Events," a guide in the Zoom plugin of the anthropics/knowledge-work-plugins repository.

1. Prepare the account once in the Zoom Marketplace portal. Create a Server-to-Server OAuth app, configure a WebSocket Event Subscription for events like `meeting.started` and `meeting.ended`, and get its subscription ID.

2. Load the `axios` and `ws` packages, and set four environment variables: `ZOOM_CLIENT_ID`, `ZOOM_CLIENT_SECRET`, `ZOOM_ACCOUNT_ID` and `ZOOM_WEBSOCKET_SUBSCRIPTION_ID`.

3. Request an access token. The client ID and secret are joined with a colon, base64-encoded and sent as Basic authorization, while the grant type and account ID travel in a form-encoded body. The token is the response's `access_token` field.

```javascript
async function getAccessToken() {
  const credentials = Buffer.from(
    `${process.env.ZOOM_CLIENT_ID}:${process.env.ZOOM_CLIENT_SECRET}`
  ).toString('base64');

  const response = await axios.post(
    'https://zoom.us/oauth/token',
    new URLSearchParams({
      grant_type: 'account_credentials',
      account_id: process.env.ZOOM_ACCOUNT_ID
    }),
    {
      headers: {
        'Authorization': `Basic ${credentials}`,
        'Content-Type': 'application/x-www-form-urlencoded'
      }
    }
  );

  return response.data.access_token;
}
```

4. Fetch the meeting's details with a GET request that carries the token as a Bearer credential.

```javascript
const token = await getAccessToken();
const response = await axios.get(
  `https://api.zoom.us/v2/meetings/${meetingId}`,
  { headers: { 'Authorization': `Bearer ${token}` } }
);
```

5. Open the WebSocket. Here the token goes in the URL, as a query parameter beside the subscription ID.

```javascript
const accessToken = await getAccessToken();
const subscriptionId = process.env.ZOOM_WEBSOCKET_SUBSCRIPTION_ID;
const wsUrl = `wss://ws.zoom.us/ws?subscriptionId=${subscriptionId}&access_token=${accessToken}`;
ws = new WebSocket(wsUrl);
```